**My manager wants a short list of things we could build on Inference hooks. What belongs on it?**

Inference hooks, a Claude Enterprise feature, send governed requests to an AI security server that your organization or its security vendor operates, and that server returns allow or deny. Five uses fit that design:

- **Data loss prevention (DLP)**, the most common deployment, which denies prompts that a DLP scanner flags.
- **Sensitivity label checks** on uploaded files, using file checks (beta).
- **Real-time transcript archival**, saving each transcript as it arrives.
- **Prompt telemetry**, measuring how your organization uses Claude at the moment of use.
- **Policy engines** that enforce your organization's own rules before inference.

Not all of them block anything: an archiver always returns `allow`.